A 401 or 403 from the Claude Managed Agents API has three possible causes in the troubleshooting list of the launch-your-agent Claude Code skill: the API key is not in `.env`, the key was mistyped, or there is a billing issue. `.env` is the file that holds the founder's `ANTHROPIC_API_KEY`. The skill's fix is to correct that file, re-`source` it and retry once. Its setup loads the file like this:

```bash
set -a; source .env; set +a
```